**Q: Reading test-set failures is fine as long as I don't copy them into the prompt, right? I just want more ideas for improving our Claude app.**

No, reading them is already a leak. In hill-climbing (run a fixed eval, read failures, change the app, rerun), the held-out test split is the only thing separating a real improvement from an overfit one. Don't open test transcripts at all, and don't let test-case content shape a proposed change. The analyzer, meaning whoever or whatever reads failures and proposes edits, works from train transcripts only. The headline number comes from the test set: its delta against the starting point is the result, while gains on the train cases you read are supporting detail.